**Q: Prereqs for a Linux Zoom meeting bot? SDK version, credentials, scopes.**

A: The Meeting SDK Bot (Linux) guide in the Zoom plugin, a partner-built Claude plugin in anthropics/knowledge-work-plugins, asks for Zoom Meeting SDK v5.15+ (Linux). For credentials, you need Meeting SDK JWT credentials, meaning the SDK Key and Secret, and either a Server-to-Server OAuth app or an OAuth app for REST API access. The required REST API scopes are `meeting:read` and `user:read`. A third scope, `meeting:write`, is optional and applies if you are triggering meetings. The guide's list also includes having the Raw Data entitlement enabled in the account settings.